Binder Gauntlet, Anthropic's skill for designing and checking de novo miniprotein binders, is meant to let its checks steer the run. According to its guide, a good run leaves entries in the validation dossier's "set aside" section, and the report states that Claude dropped or redesigned some candidates mid-run. The guide names four causes: an interface liability, a hydrophobic free face, a self-association hit or a failed monomer refold. If Claude wrote the dossier only after the final pick, the dossier should state that as well.